# Worked example: finding a schema error in an MCP App view's console

A developer has a shopping list MCP App with one app tool, `add_item`, registered through `app.registerTool` in the view's TypeScript script. (A view is a rendered instance of the app's UI in Claude; an app tool lets Claude change it.)

**First run.** The script fails with `app.registerTool is not a function`. That message points to an `@modelcontextprotocol/ext-apps` package older than 1.7.0. The choices are to upgrade or to use the `onlisttools` and `oncalltool` handlers. The developer upgrades to a 2.x release.

**Second run.** The view renders and throws nothing, yet Claude never calls `add_item`. The causes to check for this symptom are a change requested in the same message that opened the app, an `inputSchema` that isn't a schema object, a view that exceeds an app tool limit or that Claude can't reach, and an organization or conversation without app tools. The developer used two messages and passed a zod schema object, so the next move is to read the traffic.

**Reading the messages.** Developer tools show what passes between the view and Claude. The MCP Apps SDK logs these protocol messages with `console.debug`, so the developer turns on Chrome's **Verbose** level. A line starting with `Sending message` holds the view's answer to `tools/list`:

```
Schema (vendor: zod) does not implement Standard JSON Schema (~standard.jsonSchema)
```

With `@modelcontextprotocol/ext-apps` 2.x, a schema from zod 4.1 or earlier produces this error. The project has zod 4.1 installed, and the fix is to upgrade zod to 4.2 or later.